# How to load settings, plugins and MCP servers into Claude Code agent view

Agent view, opened with `claude agents`, is Claude Code's research-preview screen for dispatching and watching background sessions. It takes the same configuration flags as `claude` for settings, plugins, MCP servers and extra directories. Every one of those flags is handed on to the sessions you dispatch, so a plugin or MCP server loaded at launch is available in them. Agent view also applies three of the flags to itself: `--settings`, `--setting-sources` and `--plugin-dir`.

**1. Choose the settings.** Pass `--settings <file-or-json>` to override settings, giving either a file path or an inline JSON string. The file has to exist, or Claude Code exits with `Settings file not found`. To load only certain settings sources, name them with `--setting-sources <sources>`. Both flags affect agent view and its dispatched sessions.

```bash
claude agents --settings ./ci-settings.json --add-dir ../shared-lib
```

**2. Add directories, plugins and servers.** `--add-dir <path>` grants file access to another directory. `--plugin-dir <path>` loads a plugin from a local directory. `--mcp-config <file-or-json>` loads MCP servers from a config file or a JSON string.

**3. Repeat the flag for each value.** The space-separated form, such as `--add-dir a b c`, isn't supported by `claude agents`. Write each of these three flags once per value:

```bash
claude agents --add-dir ../shared-lib --add-dir ../docs \
  --plugin-dir ./my-plugin --mcp-config ./servers.json
```

**4. Skip the usual MCP servers if you don't want them.** Adding `--strict-mcp-config` leaves out the servers configured in places such as `.mcp.json` and loads those you pass with `--mcp-config`. What the flag does under a managed MCP file, `managed-mcp.json`, is a separate case.

```bash
claude agents --mcp-config ./servers.json --strict-mcp-config
```